Before writing any parsing code, Ingrid, a data engineer, wants to define the shape of what comes back when her pipeline requests organization invitations from the Claude API. Her first guess was a bare array of records.

The List Invites endpoint, `GET /v1/organizations/invites`, returns an object with four fields. `data` is an array of `OrganizationInvite` items, the invites themselves. `first_id` and `last_id` hold the first and last IDs in that array, and each is a string or null. `has_more` is a boolean that indicates whether more results exist in the requested page direction.

Ingrid reads her records from `data` and marks both ID fields as nullable in her schema. She also notes that `has_more` refers to the direction she asked for, whether she paged forward with `after_id` or backward with `before_id`.